Marta maintains a Claude Code mod that lists her team's open tickets in a pane, each with a clickable address. In her terminal the addresses work. A teammate using the Desktop app sees only plain text, and so does another in the VS Code extension.

The cause is the `href` on the mod's `Link` element. The Desktop app and VS Code draw a `Link` as plain text unless three conditions hold. The URL must use `https:`, or be an `http://localhost` address like `http://localhost:3000`. It must contain no `@`, so an `@` in the path or query has to be written `%40`. Its spelling must equal what `new URL(href).href` returns, except that a missing `/` after the host is allowed. The terminal applies none of these rules, which is why Marta never noticed.

Her ticket URLs carried an email address in the query. Encoding its `@` as `%40` fixes them.